"Switched OK", followed by a fresh picture of the page, is what a podcast fact-checking tool sends back each time Claude moves between tabs. The developer assumed more feedback would help.

For the browser use tool (`browser_toolset_20260801` on the Messages API, running `claude-opus-5-5` in this product), that is the wrong result shape. When `new_tab`, `list_tabs`, `switch_tab` or `close_tab` succeeds, the application returns exactly one `browser_state` block, with no text and no image. That block is how the application reports which tabs exist. Claude never receives it directly, because the API renders the text Claude reads from it.

After a successful switch to `tab-2`, the result holds only this:

```json
{
  "type": "browser_state",
  "tabs": [
    { "tab_id": "tab-1", "title": "Transcript", "url": "https://example.com/transcript" },
    { "tab_id": "tab-2", "title": "Citation", "url": "https://example.com/citation", "active": true }
  ]
}
```

`tabs` is the full inventory after the call, and when it isn't empty exactly one entry is active.